**Our team avoids beta features in production. Are Claude's search result content blocks still beta?**

They left beta on August 8, 2025, on two platforms: the Claude API and Vertex AI. From that date the beta header `search-results-2025-06-09` was no longer required on either of them. Search result content blocks are the feature that enables natural citations with proper source attribution in RAG (retrieval-augmented generation) applications, and they had been in beta since July 3, 2025.

The August announcement did not list Amazon Bedrock. If that is where you run Claude, the relevant date is November 21, 2025, when search result content blocks became available on Bedrock with no beta header required.